The log of a concert-setlist collector on `claude-haiku-5-5` shows twelve calls to the method that reports open tabs, but only nine tab summaries in the conversation. Its developer opened a bug ticket against himself.

The mismatch is expected with the browser toolset class, in beta in the Python and TypeScript SDKs. After each call that returns a result, the SDK invokes the driver's `_browser_state` (TypeScript: `browserState`). Refused calls and failed calls count too. The `browser_state` block built from that report, however, is attached only to the end of a successful result. An error result has no such block.

In his run, one call was refused by the URL policy and two failed, which accounts for the gap of three. The method has to work right after a failure, because any exception it raises becomes `ToolsetUsageError` and stops the run.